Seeing how Claude Sonnet 5.5 reasoned about a prompt takes one extra key in the request. Left at its default of `"omitted"`, the display setting for extended thinking yields thinking blocks with no text in them. To get readable content, in the form of a summary of the model's thinking, change `display` to `"summarized"`. The full argument for an Anthropic Python SDK call to `claude-sonnet-5-5`, which also selects adaptive thinking (the model decides how much to think), is:

```python
thinking={"type": "adaptive", "display": "summarized"}
```